**A run has ended but the agent has not responded**

The stream of a Claude Managed Agents (beta) session shows `workflow_run.status_ended` for a dynamic workflow run, yet the agent's usual follow-up turn on the run's ending notice (the server's message that the run is over) does not arrive. One cause is that the session was already paused on reaching its spending limit when the run finished. Waiting will not release the turn; the client has to act by raising or removing the session's budget.